`anthropic-version: 2026-10-21` is one of two headers on any Claude Enterprise Plugins API request sent without the SDK or the `ant` CLI; the other is `x-api-key`. A third header, `content-type: application/json`, is added only when the request has a JSON body. The SDK and the CLI send `anthropic-version` on the caller's behalf.

```
x-api-key: <Enterprise Admin API key>
anthropic-version: 2026-10-21
content-type: application/json
```